A furniture retailer is building a shopping assistant, and three kinds of people touch it: an analyst who looks at what exists, a backend service that sends chat requests, and a lead who runs the account. The lead doesn't want to design permissions from scratch.

Claude Models on Google Cloud (Anthropic managed), the Claude API run by Anthropic and reached through a Google Cloud project, comes with three predefined IAM (Identity and Access Management) roles. Each one is granted on the project:

* `roles/claude.viewer`, displayed as Claude Viewer, is read-only and suits the analyst.
* `roles/claude.user`, displayed as Claude User, can send messages and suits the backend service.
* `roles/claude.admin`, displayed as Claude Admin, adds organization-level permissions and suits the lead.

The roles build on each other: User includes everything in Viewer, and Admin includes everything in User.